The Messages API is the recommended next topic once a developer has completed the Claude API quickstart, which ends with sending Claude one question and receiving its answer. The reason for studying it next is reach: its patterns are used in every Claude integration. The guide titled "Using the Messages API" teaches those patterns, building on the single request made with cURL, the `ant` CLI, or an Anthropic SDK.